**Who is in charge of each feature?**

Two teammates building a legal drafting assistant on Claude disagree about a design. One wants to expose everything as an action for the model to call. The other points out that some features should be driven by their application, and some by the lawyer at the keyboard.

The Model Context Protocol (MCP), a protocol for connecting Claude to external services and data, settles the question by control. Its three primitives divide this way:

- Tools are model-controlled.
- Resources, which expose read-only data, are app-controlled.
- Prompts, which are pre-crafted instructions for common workflows, are user-controlled.

For each feature, the team asks who should control it. An edit left to the model's decision is a tool. A clause library that the app reads is a resource. A "format this contract" workflow that the lawyer starts is a prompt.